**Q: I've been treating a Zoom Phone common area's settings as one object that I PATCH at `/settings`. Does the API work like that?**

It doesn't, going by the Phone API reference in the partner-built Zoom plugin in Anthropic's knowledge-work-plugins repository. The path ending in `/settings` is listed only with GET, which reads the common area's settings. Changes go to an individual setting, named by `{settingType}` in the path: POST adds it, PATCH updates it and DELETE removes it.

```
GET    /phone/common_areas/{commonAreaId}/settings                getCommonAreaSettings
POST   /phone/common_areas/{commonAreaId}/settings/{settingType}  AddCommonAreaSetting
PATCH  /phone/common_areas/{commonAreaId}/settings/{settingType}  UpdateCommonAreaSetting
DELETE /phone/common_areas/{commonAreaId}/settings/{settingType}  deleteCommonAreaSetting
```

The operation IDs on the right vary in case: the add and update IDs start with a capital letter, while the get and delete IDs start in lowercase.